When the terminal lets you look at a Claude Managed Agents session but not act on it, check the state of the session. The terminal view of `ant beta:sessions connect`, part of the `ant` CLI since version 1.32.0, normally allows messages, interrupts and tool approvals. It becomes read-only in two cases: the session has been deleted, or the session is `terminated`.